Lena, in-house IP counsel at a logistics software company, wants to know which problems are serious enough to stop a disclosure at the first pass and not send it on for more work.

The `/ip-legal:invention-intake` skill, in the ip-legal plugin of Anthropic's claude-for-legal repository, reserves its DECLINE verdict for cases where a screen hit a fatal flag. It lists five: the invention is barred by a disclosure over 12 months old with no foreign rights concern; it is plainly obvious; it is plainly abstract under Alice, part of the Alice/Mayo analysis of US § 101 eligibility; it falls outside the company's technology areas of interest; or it is fundamentally undetectable with no trade-secret path. Claude must state the reason clearly. A flag that only needs more facts or a specialist's read leads to INVESTIGATE, the verdict for open items.